Resource limits in Claude Managed Agents (beta) are counted per session and depend on the kind of resource, a resource being something attached to the session. File resources have a maximum of 999. Resources of type `memory_store`, which hold persistent cross-session memory, have a maximum of 8. GitHub repositories are not restricted to one, since a session can attach several.